# Worked example: reading a prepaid credit purchase in the Claude API compliance feed

A finance analyst wants to know how much credit an organization received and what kind it was. The Claude API endpoint `GET /v1/compliance/activities` reports that prepaid credits were bought for the organization with a `platform_prepaid_credits_purchased` activity. Suppose it returns this record, shown without its `actor` and several optional fields:

```json
{
  "type": "platform_prepaid_credits_purchased",
  "amount_minor_units": 25000,
  "currency": "USD",
  "purchase_path": "api_credits",
  "bundle_id": null,
  "purchase_id": "cpur_01HX..."
}
```

**Step 1: convert the amount.** `amount_minor_units` is the credit granted by the purchase, counted in the smallest unit of `currency`, which is an ISO 4217 code. For "USD" the unit is the cent, so 25000 means $250.00, not $25,000.

**Step 2: classify the credit.** `purchase_path` has three listed values. `api_credits` stands for API Console prepaid credits, `usage_credits` stands for extra usage credits on a subscription plan, and `unspecified` is the third. This record belongs in the analyst's API Console column.

**Step 3: check for a bundle.** `bundle_id` identifies the predefined credit bundle when the purchase was of a bundle rather than a custom amount. It is null here, so the record names no bundle.

**Step 4: note the reference.** `purchase_id` identifies the purchase that was paid. Like `bundle_id`, it is optional and can be null, so a report cannot depend on finding it in every record.

The analyst logs $250.00 of API Console prepaid credit against "cpur_01HX...".